Codebases with hundreds of thousands of folders and millions of files are one edge case that Anthropic flagged for Claude Code, and legacy systems kept in version control other than git are another. In such environments, Anthropic cautioned on May 14, 2026, in its article on large codebases, the usual method of giving Claude context can fail. That method is the hierarchical CLAUDE.md approach, in which context files at the root and in subdirectories are layered together.